A prior-authorization specialist asks for a list of all medications in a very long note. The list that comes back reads as finished, but he later finds entries in the note that it skipped.

Silent output truncation is the name for this in the clinical-note-extract skill, found in the healthcare plugin of Anthropic's anthropics/healthcare repository. It is failure mode 6 in the skill's catalog: under "list all X," the extracting model returns a subset and presents it as complete. The catalog adds that on long inputs "the dominant error is omission, not hallucination," so checking only the returned items for accuracy would miss the problem.

The guard is the orchestrator's completion report, step 4 in SKILL.md. Because nothing in a truncated output signals trouble, the catalog calls for a structural guard, here an explicit completeness count.